**`CLAUDE_CODE_RETRY_WATCHDOG`**

`CLAUDE_CODE_RETRY_WATCHDOG` gained two effects on retries in Claude Code 2.1.199 (July 2, 2026). First, it raised the default retry count for non-capacity transient errors to 300. Second, it lifted the cap of 15 on `CLAUDE_CODE_MAX_RETRIES`. The default of 300 was stated for transient errors that are not capacity errors.